Warp is a partner product listed on the Claude Marketplace. It appears in the Agentic Infrastructure category and carries the label "Powered by Claude". The listing sums up the product in one line: "Warp helps engineering teams build self-improving cloud software factories with open, flexible infrastructure." In Warp's usage, a software factory is a set of specialized agents orchestrated to automate engineering workflows.